**Q: Can my ordinary Claude Code hooks react to notifications that a mod raises?**

Yes. A mod is a plugin that registers hooks as JavaScript functions, which Claude Code calls in its own process. When a mod raises a notification with `$.ui.notify`, the `Notification` hook event fires with the type `plugin_notification`. The `title` in your hook's input is the mod's name, unless the mod set a title of its own. Match on the type like this:

```json
{
  "hooks": {
    "Notification": [
      {
        "matcher": "plugin_notification",
        "hooks": [
          {
            "type": "command",
            "command": "/path/to/mod-alert.sh"
          }
        ]
      }
    ]
  }
}
```